**Q: I figured Claude Code logs an error event for each failed API attempt, so I was going to alert only after several in a row. Is that how it works?**

No. Claude Code retries failed API requests internally, and it doesn't emit an error event for each try. It sends a single `claude_code.api_error` OpenTelemetry event, and only once it has given up on the request. One such event is therefore already the terminal signal for that request, and waiting for several in a row would mean waiting for several separate requests to fail.

To see how many tries went into the failure, read the event's `attempt` attribute, which records the number of attempts.